The `content` and `usage` fields carry the result of a PDF request to Claude's Messages API. Claude's analysis of the document appears as text blocks in `content`, while `usage` reports token consumption as `input_tokens` and `output_tokens`. An excerpt of a sample response from `claude-opus-5-6` shows both:

```json
{
  "model": "claude-opus-5-6",
  "content": [
    {
      "type": "text",
      "text": "This document is an addendum to the Claude 3 model card, reporting updated evaluation results. The key findings include..."
    }
  ],
  "stop_reason": "end_turn",
  "usage": {
    "input_tokens": 45000,
    "output_tokens": 300
  }
}
```